**Moving one workspace from zero retention to 30 days**

Switching a workspace out of legacy zero data retention (Legacy ZDR) takes a selection, a save and an acceptance of terms, and nothing takes effect before the last of these. An organization whose Business Associate Agreement (BAA) covers protected health information only under ZDR must not send such information through the switched workspace. In the Claude Console, pick the workspace in the top dropdown, choose **Standard data retention**, click **Save**, then accept the terms shown in the confirmation dialog. All of it happens on the Data retention page, `platform.claude.com/data-controls/retention`.